**Decision guide: what to suspect when a number looks odd**

This guide follows the `/validate-data` skill in Anthropic's Data Analyst plugin, which reviews an analysis before it is shared. The skill names five red flags that warrant investigation.

**A count or sum is an exact round number.** Suspect a filter or default value issue.

**A rate is exactly 0% or 100%.** The data may be incomplete.

**Several time periods or segments show identical values.** The query is possibly ignoring a dimension.

**The result perfectly confirms the hypothesis.** Investigate it, because reality is usually messier.

**A metric changed by more than 50% period-over-period with no obvious cause.** Investigate this as well. The skill's magnitude checks, its plausibility tests for key numbers, raise a related question: is month-over-month growth of 50% or more realistic, or is there a data issue?

Two further magnitude checks cover averages and percentages. An average should be reasonable given what is known about the distribution, and segment percentages should add up to roughly 100%.

For verifying a figure, the skill supplies five cross-validation techniques. An analyst can compute the metric in two different ways and confirm that the results agree, or pick a few specific entities and trace their records by hand. The figure can be compared with known benchmarks such as published dashboards, finance reports or prior analyses. The last two techniques are reverse engineering the result from its components and running boundary checks on very narrow slices of the data.